Not every response in a Claude API tool conversation ends with a finished answer or a complete tool call. A turn may stop with `pause_turn` and need to be continued, or the `max_tokens` limit may arrive in the middle of a tool call. Go developers can leave both to the SDK: the paused turn is picked up again automatically, and the truncated call is left unexecuted. The component that does this is `BetaToolRunner`, the Go SDK's tool runner, which is in beta.